Credentials placed in a forward proxy address would be stored in the pod spec and in the Helm history of a Claude Enterprise MCP tunnel release. Keep the address free of them, and where the proxy asks for credentials, favor a proxy rule that admits the stack without any. The plain address becomes this entry:

```yaml
- {name: HTTPS_PROXY, value: "http://proxy.example.corp:3128"}
```

Add it in `values.yaml` under both `setup.extraEnv` and `tunnel.client.extraEnv`, merging into existing keys such as `tunnel`.